**Public client, signing in with Claude. Is PAR off limits since I have no client assertion?**

PAR is open to you. When signing in with Claude (a beta feature), a public client may choose between a standard authorization request and a pushed authorization request (PAR), where the parameters travel in a request body instead of the query string. Having no client assertion is normal for this client type: a public client doesn't send one. Out of the client authentication parameters, the only one it includes is `client_id`. So pick whichever request style suits your app, supply `client_id`, and omit the remaining client authentication parameters.